When an agent works out which Agent Skill fits a request, it matches the request against one piece of text from the skill's SKILL.md file. For that reason, Anthropic says this text must state what the skill does and when to use it. It can't be left empty, can't run past 1,024 characters, and can't contain XML tags. The text is the `description` field of the YAML frontmatter, for example:

```
description: Anthropic's official brand colors and typography…
```